`ClaudeSDKClient` replaces `await Runner.run(agent, msg)` when a Python app moves from the OpenAI Agents SDK to the Claude Agent SDK. The OpenAI call runs the loop and returns an object whose text is in `result.final_output`. The Claude client is an async context manager: `.query(msg)` sends the message, and iterating `.receive_response()` yields each tool call, text block and the final result in order as they arrive. Below, `options` is a `ClaudeAgentOptions`.

```python
from claude_agent_sdk import ClaudeSDKClient

async with ClaudeSDKClient(options=options) as client:
    await client.query("Lunch with Acme, $47")
    async for event in client.receive_response():
        print(event)
```